**My manager wants a real before-and-after dollar figure for prompt caching on the Claude API, not a projection. Is there one?**

There is one for Claude Sonnet 5. On August 19, 2026, Anthropic ran its 20-issue triage job three times with prompt caching off and three times with it on, with `max_tokens` at 700 and thinking left at the model's default. An uncached session averaged $3.36 USD, and a cached one averaged $0.57 USD, which is an 83% saving. Both sides were actual runs, unlike the Claude Sonnet 5.5 and Claude Opus 5.5 caching figures, which come from re-pricing recorded token counts. The number describes that job on that model.